**Q: How does Claude categorize candidates in the Claude Security Default Attack Surface Reduction stage?**

Each candidate, meaning code reachable by default but unused by default functionality, is classified along four reachability axes. The stage, part of the attack-surface-analysis skill in Anthropic's Claude Security plugin for Claude Code, tells Claude to apply all four to every candidate:

1. Authentication: whether an unauthenticated attacker can reach the code.
2. Interaction: whether reaching it requires victim action.
3. Configuration gating: reachable by default, only behind an explicit opt-in, or compiled out.
4. Protocol session state depth: how far into a session the code becomes reachable.

The goal is to move complex code one step along any of these axes. Making the code unreachable entirely is better still.